**Where to click for 30-day retention**

To give one workspace of a legacy zero data retention organization 30-day retention, open `platform.claude.com/data-controls/retention` in the Claude Console and pick the workspace from the dropdown at the top of the page. Keep protected health information (PHI) out of that workspace if the Business Associate Agreement covers PHI only under zero data retention. The option to select reads **Anthropic managed** in some organizations, for example those approved for Enterprise Frontier Safeguards, and otherwise reads **Standard data retention**. Saving it opens a dialog whose terms must be accepted.